**How do I loop over all my uploaded files? Claude Files API, TypeScript.**

Call `client.files.list()` and iterate over it asynchronously with `for await`. Each pass through the loop gives you one file object.

```typescript
import Anthropic from "@anthropic-ai/sdk";

const client = new Anthropic();

for await (const f of client.files.list()) {
  console.log(`${f.id}: ${f.filename} (${f.size_bytes} bytes)`);
}
```

This prints one line per file, with its ID, name and size in bytes. The `client.files` methods require version 0.119.0 or later of the Anthropic TypeScript SDK, and because the Files API has left beta, the request carries no beta header. Listing files is free.